A freelance developer wants his laptop ready before an agent workshop starts. Ship Your First Managed Agent, from Anthropic's anthropics/cwc-workshops repository, needs Python 3.10+, Claude Code and an Anthropic API key, which the organiser supplies in a workshop. Setup runs as follows:

```bash
git clone https://github.com/anthropics/cwc-workshops
cd cwc-workshops/ship-your-first-managed-agent

python -m venv .venv
source .venv/bin/activate          # Windows: .venv\Scripts\activate

pip install -r requirements.txt
cp .env.example .env               # then put the ANTHROPIC_API_KEY in .env

python data/generate_log.py        # writes data/app.log (74k lines, not in git)
streamlit run app.py
```

The log has to be generated because it is not stored in git. The last command opens the dashboard at `localhost:8501`, where Metrics, Logs and Deploys work and the SRE Agent panel says "agent offline". He then opens Claude Code in the same directory, in a second terminal.